Knitters consult a pattern helper on Claude Opus 5.6, work a few rows, and come back roughly 20 minutes later with another question. Each return reprocesses the full pattern and stitch glossary.

The default prompt cache entry lasts 5 minutes, so it has expired by then. Start-to-start gaps of 5-60 minutes, such as a user replying after 20 minutes or an agentic side-task running between reads, are the only window where the 1-hour TTL's 2× write price pays off:

```json
"system": [
  {"type": "text", "text": "<pattern and glossary>", "cache_control": {"type": "ephemeral", "ttl": "1h"}}
]
```

If the helper ran on Claude Fable 5.2, Claude Fable 5.1 or a Mythos counterpart, the advice would change. There, staying on the 5-minute TTL and re-sending the previous request with `max_tokens: 0` before expiry is usually cheaper, unless pauses regularly approach an hour.